Two colleagues at an online tutoring company disagree about a checklist. One verified their Google Cloud Storage bucket by clicking a button in the Claude Console. The other insists on a scripted verification as well, assuming that it checks something different.

It doesn't. With customer-owned storage in Enterprise Frontier Safeguards (in beta), a workspace's Sealed Safety Data goes to a bucket in your own cloud account, and Anthropic tracks that bucket with a record. The Admin API names the record an External Storage, and the Claude Console names it a storage destination. The Console's **Test setup** button sends the same request as the Admin API's activate call, shown here in the Python SDK:

```python
client = anthropic.Anthropic()

storage = client.beta.organization.external_storage.activate(
    "estrg_01SDCCSbTxrXDpWc1phhtcfK"
)
```

A pass appears as **Ready** in the Console, while the API reports the status `available`.